A museum keeps Claude switched off across its Slack workspace, but the exhibits team wants to try it in their one planning channel. The administrator fears she must switch it on for everyone. Claude Tag's `enabled` setting, which says whether Claude is on, avoids that: `true` stored on a channel turns Claude on in that channel even when the workspace stores `false`. She can send it through the beta Claude API endpoint Set Up Slack Channel, `POST /v1/organizations/claude_tag/slack_channels`:

```json
{
  "slack": {"channel_id": "C0456EFGH", "workspace_id": "T0123ABCD"},
  "settings": {"enabled": true}
}
```

When the trial is over, sending null for `enabled` clears the channel's own value. The nearest settings level that sets `enabled` then decides, which here is the workspace with its `false`.